**I was taught to let exceptions propagate. Does that habit apply to scripts that Claude runs in an Agent Skill?**

Anthropic's advice for Skill scripts points the other way. The principle is called "solve, don't defer": the script deals with error conditions itself and doesn't crash and hand the problem to Claude. This Python function is the recommended style:

```python
def process_file(path):
    """Process a file, creating it if it doesn't exist."""
    try:
        with open(path) as f:
            return f.read()
    except FileNotFoundError:
        print(f"File {path} not found, creating default")
        with open(path, "w") as f:
            f.write("")
        return ""
    except PermissionError:
        print(f"Cannot access {path}, using default")
        return ""
```

Nothing is swallowed silently. A missing file gets created with default empty content, an inaccessible one falls back to a default, and each branch prints what happened before returning `""`.